Imagine 1,200 search attempts on the Claude API in a month, 200 of which end in an error. The failed attempts are not billed, which leaves 1,000 billable searches and a usage fee of $10 USD. That fee is only part of the invoice, because the content generated by the searches is also charged at standard token costs. These are the pricing rules for the web search tool, whose rate is $10 USD per 1,000 searches.